A project whose Jest tests run under `"jsdom"` has something to change before those tests use the Anthropic TypeScript SDK, the Claude API client published as `@anthropic-ai/sdk`. At this time the SDK does not support `"jsdom"`. The Jest version matters too, since support begins at Jest 28. Once the version is 28 or newer, run the tests that touch the SDK in the `"node"` environment.